**Q: Apart from the tools that start with fetch or find, what else is on the tool list for Claude's Close integration? I'm mostly curious about searching.**

Four search tools appear on the Claude marketplace listing for the Close MCP server, the Model Context Protocol (MCP) connection between Claude and Close CRM. They are `activity_search`, `lead_search`, `perform_search` and `paginate_search`. The first two are named for activities and leads, both of which are among the kinds of data that Claude can read based on your Close permissions. Three further entries sit outside the search, fetch and find groups: `org_info`, `org_users` and `mcp.read`. The last of these is written with a dot instead of an underscore.